**Inline `content` for a Claude Code plugin command**

`content` is the field that holds a command's text directly in a Claude Code plugin's manifest, `.claude-plugin/plugin.json`, so no Markdown file is needed. It goes inside the object form of the `commands` key:

```json
{
  "name": "my-plugin",
  "commands": {
    "about": {
      "content": "Summarize what this repository does in three sentences.",
      "description": "Summarize the repository"
    }
  }
}
```

This manifest creates `/my-plugin:about`. After loading the plugin, run that command in the session to confirm it loaded. Because `commands` is set, Claude Code reads the key instead of scanning the `commands/` folder.